A developer might plan interactively with Claude Fable 5.2 at `medium` effort, then want more thinking once the long, unattended stage begins, all without losing the prompt cache. The feature for this is per-message effort, which is in beta and requires the header `mid-conversation-output-config-2026-07-01` on a platform that supports it. After the level is raised, it stays in force for the conversation until a later change replaces it.